# Everyday changes in Claude Desktop v1.25927.0

Claude Desktop v1.25927.0, released on 2026-08-04, changed how people speak to Claude, how Code sessions recover from sleep, and how images reach Claude.

The composer is the box where a message is written. This release placed a chevron beside the composer's microphone button. The chevron switched between dictation and voice mode, and the app kept whichever one the user picked. Clicking the microphone itself was changed to begin dictation right away.

In Code, a session could be cut off when the computer went to sleep. The release added automatic resume for such sessions. A banner with a manual Continue button was shown only when resuming wasn't safe, and the user could continue the session in the cloud instead.

Code's Browser pane, which displays web pages, gained capture and annotation. A user could capture the page that the pane was showing, mark up what they saw, and attach the resulting image to chat. External sites could be captured too.

Cowork changed what happens to images that a user pastes or attaches. From this version, those images were added to the session's uploads folder, so Claude could open and edit the actual file.

The two image features belong to different parts of the app. Page capture and annotation was a Code feature tied to the Browser pane, while the uploads-folder behavior was a Cowork feature. The microphone chevron was a general change to the composer.